The night shift reported that a conveyor seemed to stall more than usual this week, and a maintenance planner wants to know how many hours it actually sat idle compared with last week.

The Timebase Historian plugin for Claude has a skill for this kind of question, called analyze-history. It reads and analyzes process history from the Timebase Historian, a time series historian for industrial data. The listed scope of the skill includes trends, averages, minimum and maximum, totals of running or stopped time, when something changed, and comparisons between tags or periods.

Two items on that list match the planner's need directly. A total of stopped time gives the idle hours, and a comparison between periods sets this week against the previous one. If he also wants the moment the conveyor's behavior shifted, analyze-history covers when something changed.